**Commands that lost their no-prompt status in Claude Code**

Two groups of commands that once ran without asking the user started needing permission in Claude Code 2.1.214. One group had been auto-allowed as read-only: `file` invoked with `-m`/`--magic-file` or with `-f`/`--files-from`. The other group carries daemon-redirect flags, namely `--url`, `--connection`, `--identity` or Podman's remote mode. Those prompts apply to `docker` commands, the Podman `docker` shim included.